**Q: I want to test whether Claude does better with detailed steps or with just a goal. Can I paste both prompts into one conversation?**

Use two separate new chats, so that Claude can't see the first result when it answers the second prompt. In each one, if memory is on, turn it off for that chat only before you send your first message. The Help Center shows how.

This is the setup in the Claude Academy course AI Fluency for Scientists (beta). The first chat gets the steps prompt, which is your usual method written as instructions. The second gets the outcome prompt, which says what you want and what success looks like. Then compare how much the results overlap, and what Claude considered the second time that the steps left no room for.